**`cma-dispatcher` and `cma-sandbox`: names for your own images**

`cma-dispatcher` and `cma-sandbox` are the names under which you push self-built images for `cma-sandboxes`, the Helm chart that runs one Claude Managed Agents (beta) sandbox per session on Kubernetes. Custom images are how agents get extra tools such as Python or Git. Build both from the repository at the release's tag, tag each with the chart's version, and push them to your registry. Then set `image.registry` to that registry. A setup that pins image digests must use the digests of these new images.